**The `include_archived` parameter of List Credentials**

`include_archived` is an optional boolean query parameter of List Credentials, the beta Claude API endpoint `GET /v1/vaults/{vault_id}/credentials` that lists the credentials in a vault. It controls whether archived credentials appear in the results. Its default is `false`, so a request that omits it gets no archived credentials back. Setting it to `true` adds them.

```bash
curl "https://api.anthropic.com/v1/vaults/$VAULT_ID/credentials?include_archived=true" \
    -H 'anthropic-version: 2026-10-21' \
    -H 'anthropic-beta: managed-agents-2026-04-01' \
    -H "Authorization: Bearer $ANTHROPIC_API_KEY"
```